**Do I need a separate submission for each Claude app I want my plugin to show up in?**

One submission is enough. Anthropic's directory, the catalog of plugins and connectors that people browse inside Claude, gives you a single listing across Claude's apps. You submit once in the developer portal at claude.ai/directory/manage, and the listing appears in each app that supports what your plugin contains.

That condition matters, because the contents of the plugin determine where the listing shows. A plugin bundle can hold skills, commands, agents, hooks and MCP server references, so check which apps support the components you included.